**What do I have to tell Field monitor before it can do a scan? And if I say nothing about dates, how far back does it look?**

The instructions of this Claude Managed Agents quickstart take two inputs: a topic and a lookback window, meaning the span of recent days to cover. The window has a default of 7 days, so leaving dates out gives you a week. No default is given for the topic.

With those inputs, the first step of the prompt tells the agent to search for posts that fall inside the window and match the topic. The places it names are arXiv, Hacker News, lobste.rs and high-signal blogs, with OpenAI, Anthropic, DeepMind and the well-known substacks listed as the blogs in question.